**Check, diagnose, save: how an agent keeps a lesson**

An agent that finds a bug can also record the lesson for later work. In a Claude Cookbook tutorial dated May 22, 2025, Claude Sonnet 4.6 reviewed a Python web scraper and took three steps. It looked for saved notes and found none, because this was the first run. It diagnosed a race condition, meaning unsynchronized changes to shared state by several threads. It then saved that concurrency pattern so a future conversation could use it. The feature behind the first and third steps is the memory tool, `memory_20250818`, a file-based store under `/memories` that the developer implements on the client side.